Midway through connecting her recipe-planning app's AKS backend to the Claude API, a developer reaches a dropdown in the Claude Console's **Connect workload** wizard, under the **Microsoft Entra** tile. It is labeled **Token issuer** and shows v1. A sample token that she decoded from a pod has `"ver": "2.0"` and an `iss` of `https://login.microsoftonline.com/<TENANT_ID>/v2.0`.

She should change the selection to **v2.0 (login.microsoftonline.com)**. The selector starts on v1 because that default serves tenants whose existing app registrations emit v1.0 tokens, and her token shows that hers does not.

The choice matters for Workload Identity Federation, where an Entra token is exchanged for an Anthropic access token. The federation issuer is Anthropic's record of the tenant, and its `issuer_url` has to match the token's `iss` claim exactly.